Prompt instructions that tell Claude not to think work against a developer who has turned thinking off on the Claude API: they make `<thinking>` and other internal tags more likely to show up in the text. When thinking must stay off, as with `thinking: {"type": "disabled"}` on Claude Opus 5, delete any such instruction from the prompt. The advice applies equally to Claude Sonnet 5.5 running with `thinking: {"type": "between_tools"}`.